**Deciding whether a Managed Agents task needs a multiagent session**

Claude Managed Agents (beta, header `managed-agents-2026-04-01`) lets a coordinator agent delegate work to subagents, each running in its own thread with a separate context. Three kinds of work benefit from that arrangement:

1. *Parallel research.* Several sources can be investigated at the same time, one subagent per source.
2. *Heavy reading.* A subagent works through a large body of material, and the coordinator's context does not fill up with it.
3. *Specialization.* Agents with narrow prompts and small tool sets replace a single agent that carries every tool.

A small task that takes one step is the wrong candidate. Each delegation costs a round-trip, and the subagent has to be briefed again from scratch. The briefing is unavoidable because a subagent cannot see any part of the coordinator's conversation: the task message must supply the paths, the constraints and the report format. For a one-line file rename, writing that briefing is more work than the rename.

At the large end sits a further option, the dynamic workflow run. Reviewing hundreds of documents, cross-checking many sources and applying one step repeatedly across many items are all workflow-shaped jobs. The `multiagent_20261001` type has workflows switched on by default. Leave them on, and name in the coordinator's `system` prompt the tasks that should start a run.

| Shape of the work | Choice |
|---|---|
| One small step | The agent does it itself |
| Several independent sources | Subagents in parallel |
| More reading than the coordinator should hold | A subagent reads and reports |
| Distinct skills and tools | Specialist subagents |
| Hundreds of documents, or one step over many items | A dynamic workflow run |